# Change request: set a default on the `engineering-tools` marketplace

**System:** Plugins API, Claude Enterprise organization, Enterprise Admin API key with `write:plugins`.

**Proposed change.** An installation setting determines who can use an organization-owned plugin, and a marketplace can supply a default for its plugins. The request is to set that default to `available` with the Python SDK, which sends `POST /v1/organizations/plugin_marketplaces/{marketplace_id}`:

```python
import anthropic

client = anthropic.Anthropic()

marketplace = client.organization.plugin_marketplaces.update(
    "marketplace_01VbNcMxZaSdFgHjKlQwErTy",
    default_installation_preference="available",
)

print(marketplace.default_installation_preference)
```

The call returns the marketplace. `default_installation_preference` must be supplied, and it is the endpoint's only updatable field.

**Eligibility.** The target is organization-owned and synchronized from GitHub. Synchronized and `manual` marketplaces are both supported. Had it been a member's personal marketplace, the response would be `403`.

**What is affected.** Every plugin in the marketplace without an organization-wide setting of its own starts reporting `available` as its `organization_installation_preference`. Plugins added next month are covered as well.

**How reviewers will see it.** Expect exactly one `marketplace_updated` event, however many plugins inherit the value. No per-plugin events are written and no plugin's `updated_at` moves, so a monitor that watches plugin timestamps will notice nothing.

**Rollback plan.** A different value, such as `not_available`, can be written later. Returning to the unset state is impossible: the default cannot go back to `null`, and a marketplace that has a default keeps one, just as in claude.ai.

**Safe to rerun?** Writing the value that is already set changes nothing. The exception is a marketplace that has never had a default. It displays `not_available` while holding no setting, so the first write is a real change even when the value sent is `not_available`.